**Q: What are the "big bucket" exception types in Anthropic's C# SDK? I want the broad ones before I dig into individual status codes.**

Four classes give you the broad picture, and like the other exception names in the C# SDK they begin with `Anthropic`:

- `AnthropicApiException` is the base class, which belongs last in a catch chain.
- `Anthropic4xxException` is the shared parent of all 4xx exceptions.
- `Anthropic5xxException` is thrown for status 500 or higher.
- `AnthropicIOException` covers network failures.

One caution applies to `Anthropic4xxException`. The 429 class, `AnthropicRateLimitException`, is a 4xx exception and inherits from it. Rate limits from the Claude API are retryable (except a spend-cap 429) while other 4xx errors are not, so catch `AnthropicRateLimitException` in its own clause ahead of the shared parent.